**Does one domain list cover both search and fetch on a Claude Managed Agent?**

No. In Claude Managed Agents (beta header `managed-agents-2026-04-01`), `web_search` and `web_fetch` have separate entries in the agent toolset's `configs`, and each entry holds a list of its own. The two tools can therefore name different hosts, and they can even use different kinds of list. Here, in Python, search is confined to two sites while fetch is barred from a single host:

```python
configs = [
    {"name": "web_search", "allowed_domains": ["docs.example.com", "arxiv.org"]},
    {"name": "web_fetch", "blocked_domains": ["ads.example.com"]},
]
```

If you want identical rules for both tools, set the list on both entries.